The head of a laboratory hears her most senior scientists complain about agency forms, but she fears that a new tool would force everyone to change how they work. Fatima Sabar, CEO and Founder of Bluenote, described the first half of that problem in Anthropic's case study on her company: "No PhD scientist with 20 years of experience wants to spend half their time on FDA paperwork." Bluenote builds AI agents with Claude to take on such documentation. On the second half, Bluenote's approach is to integrate with a client's existing systems and data warehouses. The aim is to meet subject matter experts where and how they already work, without disrupting established practices or compromising regulatory standards.